**Deprecated: `inferenceGatewayOidc`, `inferenceGatewayOidcAuthFlow` and gateway `"interactive"` sign-in (Claude Desktop)**

Three gateway sign-in spellings were deprecated in Claude Desktop v2.7032.0 (2026-09-22):

- `inferenceCredentialKind: "interactive"` combined with `inferenceGatewayOidc` gave way to `"external-idp"`. Versions from 2.7032.0 onward read the old pairing as `"external-idp"`.
- `inferenceGatewayOidc` gave way to `inferenceIdpOidc`, used with `inferenceCredentialKind: "external-idp"`.
- `inferenceGatewayOidcAuthFlow` gave way to `inferenceIdpAuthFlow`, used together with `inferenceIdpOidc`.

The release set no end date, and the original spellings keep working. Administrators should move to the replacements only after every desktop in the fleet runs 2.7032.0 or later.